**I've got two Claude Code sessions open in different terminals. Can I spin up a subagent in one and have it hand its findings to the other?**

No. A subagent is an assistant with its own context window that works on a delegated task, and it stays within the session that spawned it. Its summary goes back to that session's main conversation. For moving findings between separate sessions, Claude Code has cross-session messaging, and that is the feature you want here.

Subagents fit two other needs: keeping a large exploration from filling up your primary context, and running research in parallel.